On-call engineers at a bus-fleet scheduling company get one vague alert whenever their C# service fails to get an answer from Claude. They want the alert to say whether the network dropped, the API rejected the request, or the reply had an unexpected shape.

The Anthropic C# SDK separates these cases by exception type. `AnthropicApiException` means that the Claude API returned an error response. `AnthropicIOException` means that the SDK couldn't connect to the API. `AnthropicInvalidDataException` is thrown when code accesses a response property that doesn't match the expected type. All of the SDK's exceptions extend `AnthropicException`, so it works as the last handler:

```csharp
try
{
    var message = await client.Messages.Create(parameters);
    Console.WriteLine(message.Content);
}
catch (AnthropicApiException) { /* API error response */ }
catch (AnthropicIOException) { /* connection failed */ }
catch (AnthropicInvalidDataException) { /* mismatched property accessed */ }
catch (AnthropicException) { /* any other SDK exception */ }
```